**After years of Python I take it the mcp-builder checklist wants the usual hygiene, like type hints and uppercase constants. True?**

Yes, that's what it asks for. The Code Quality group in the Python MCP guide of Anthropic's mcp-builder skill checks that type hints are used throughout the code and that constants are defined at module level in UPPER_CASE. It also checks that the file includes proper imports, and it mentions Pydantic imports specifically. The guide's quick reference gives this Pydantic line among its key imports:

```python
from pydantic import BaseModel, Field, field_validator, ConfigDict
```

In the guide's best practices, type annotations cover both function parameters and return values, and imports are grouped as standard library, third-party and local.